The `limit` query parameter of `GET /v1/organizations/rate_limits`, the Claude API's beta List Organization Rate Limits endpoint, caps how many items a page holds. Its minimum is `1` and its maximum is `1000`. The parameter is optional, and leaving it out returns every remaining matching entry in a single page, with the `next_page` cursor set to `null`. The request below asks for pages of at most 10 entries.

```bash
curl "https://api.anthropic.com/v1/organizations/rate_limits?limit=10" \
    -H 'anthropic-version: 2026-10-21' \
    -H "Authorization: Bearer $ANTHROPIC_API_KEY"
```